"Surely the shared key lives in the default workspace," says a developer at an event-catering marketplace. The key works for both the menu generator and the quote writer, yet listing keys with the default workspace's ID doesn't show it.

The Admin API treats the default workspace like any other filter value: its ID returns only keys scoped to the default workspace. A key with `scope` `{"type": "organization"}`, which can work in several workspaces, isn't returned under any `workspace_id` filter. Dropping the parameter brings it back:

```python
client = anthropic.Anthropic()

for api_key in client.organization.api_keys.list(limit=10):
    print(f"{api_key.id}: {api_key.name} {api_key.scope}")
```

Without `workspace_id`, this Python call returns every Developer API key that the calling credential can list, organization-scoped keys included. The `scope` field then separates those keys from the ones tied to a single workspace.